**Choosing a retry setting for failed API requests in Claude Code**

Ten retries is what Claude Code gives a failed API request by default, though `529` overloaded errors can end the attempts sooner. To pick a different count, use `CLAUDE_CODE_MAX_RETRIES`, bearing in mind that v2.1.186 introduced a ceiling of 15. A session left running with nobody watching may have to outlast a longer outage, and the variable meant for that case is `CLAUDE_CODE_RETRY_WATCHDOG`. Starting with v2.1.199, it lifts the ceiling and makes the default count higher.

```json
{
  "env": {
    "CLAUDE_CODE_MAX_RETRIES": "5"
  }
}
```